**Controlled documents and the Claude for Manufacturing house style**

A controlled document, in the Claude for Manufacturing plugin, is an output with a plant-specific or customer-specific shape. The plugin's artifact style forbids giving one the house look. An NCR, an 8D, a quote or a supplier RFQ package uses the plant's or the customer's template. The rule appears in `shared/artifact-style.md` as "Do not house-style a controlled document."